**Briefing: financial-model conventions in Anthropic's xlsx skill**

Anthropic's xlsx skill, published in the anthropics/skills repository, gives Claude default conventions for financial models. They apply unless the user says otherwise or the existing file already does something else.

**Color code**

| Appearance | RGB | Meaning |
|---|---|---|
| Blue text | `0,0,255` | Hardcoded inputs and scenario levers |
| Black text | | Formulas |
| Green text | `0,128,0` | Links to another sheet |
| Red text | `255,0,0` | Links to another file |
| Yellow fill | `255,255,0` | Key assumptions and cells the user should fill in |

**Numbers.** Currency takes the format `$#,##0`, and the header names the unit, for example `Revenue ($mm)`. Negative figures sit in parentheses. A zero displays as `-`, including in percentages, and the pattern `$#,##0;($#,##0);-` shows both rules for currency. Valuation multiples are formatted `0.0x`. A year is entered as text, `"2024"`, and never appears as `2,024`.

**Percentages.** The format is `0.0%` and the stored value is a fraction. Storing `0.15` renders `15.0%`, while storing `15` renders `1500.0%`.

**Structure.** Each assumption lives in its own labeled cell, and the formulas that use it point to that cell. Growth is written `=B5*(1+$B$6)`, never `=B5*1.05`. Formulas stay consistent across every projection period, since the skill calls a lone edited cell mid-row the commonest silent error. Denominators that can be zero are guarded.